**Lab exercise: claim a session and map its fields in Python**

In this exercise you replace `ant beta:worker poll --on-work` with your own code for Claude Managed Agents (beta) self-hosted sandboxes. The tool for this is an SDK poller, which polls the work queue and yields each claimed session. Python offers `work.poller()`, TypeScript offers `new WorkPoller()`, and Go offers `environments.NewWorkPoller()`. Launching the sandbox and forwarding the item's `secret` (Go: `Secret`) is left to you.

**Task 1.** Open the poller on the host with the environment's key and ID. Setting `auto_stop=False` leaves the stop call to the sandbox that you launch.

```python
environment_key = os.environ["ANTHROPIC_ENVIRONMENT_KEY"]
environment_id = os.environ["ANTHROPIC_ENVIRONMENT_ID"]
async with AsyncAnthropic(auth_token=environment_key) as client:
    async for work in client.beta.environments.work.poller(
        environment_id=environment_id,
        environment_key=environment_key,
        auto_stop=False,
    ):
        await launch_container(work)
```

**Task 2.** Inside `launch_container`, map the fields. Each `work` is a `BetaSelfHostedWork` from `anthropic.types.beta.environments`. Note that `work.id` identifies the work item, while the session ID sits at `work.data.id`.

```python
env = os.environ | {
    "ANTHROPIC_WORK_ID": work.id,
    "ANTHROPIC_SESSION_ID": work.data.id,
    "ANTHROPIC_WORK_SECRET": work.secret or "",
}
```

**Task 3.** Start the container with an allowlist of names.

```python
SANDBOX_ENV = (
    "ANTHROPIC_ENVIRONMENT_ID",
    "ANTHROPIC_WORK_ID",
    "ANTHROPIC_SESSION_ID",
    "ANTHROPIC_WORK_SECRET",
    "ANTHROPIC_BASE_URL",
)
forward = [arg for name in SANDBOX_ENV for arg in ("-e", name)]
launcher = await asyncio.create_subprocess_exec(
    "docker", "run", "--rm", "--detach", *forward, "your-image", env=env
)
await launcher.wait()
```

**Check your work.** The `env` dictionary includes the host's environment key, yet only the five listed names are passed with `-e`, and `ANTHROPIC_BASE_URL` goes through only when the host has it set. If you substitute another launcher for `docker run`, it must also withhold the environment key and your API key.